Producing too much in response to a subpoena can waive privilege or impose a burden the company should have objected to. Producing too little exposes it to contempt. Timing adds two more risks: the deadline can be missed, and so can the window for a motion to quash. These four failure modes are the ones listed by `/subpoena-triage`, the skill in claude-for-legal's litigation-legal plugin from Anthropic that classifies a subpoena and drafts a compliance plan with an objections framework.